**The badge says Custom tier, but nobody negotiated one**

While debugging a warehouse inventory chatbot, a developer opens the Claude Console, sees a **Custom tier** badge, and wonders whether someone arranged special terms. Meanwhile, the chatbot's throttling code relies on numbers hard-coded months ago.

On Claude Models on Google Cloud (Anthropic managed), the Claude API run by Anthropic and reached through a Google Cloud project, that badge reads **Custom tier** for every organization, whatever its actual usage tier. It doesn't reveal which tier applies.

The organization's rate limits are listed on the same Rate limits page, at `platform.claude.com/spending/rate-limits`. To replace the hard-coded values, the chatbot can read its limits from code with the Rate Limits API. On this offering, rate limit endpoints use the base URL without the workspace.